Inspecting outgoing traffic from a crossword-hint app, a developer searches the HTTP headers for the name of the experimental Claude capability she switched on. It isn't there, and she suspects that the Anthropic SDK dropped it on the way to Amazon Bedrock.

She is looking in the wrong part of the request. On Bedrock's `bedrock-runtime` endpoint, the Anthropic SDK and the `ant` CLI both call Amazon's InvokeModel API. InvokeModel takes the names of betas (opt-in features enabled per request) from an array called `anthropic_beta` inside the JSON request body. Headers are not where it reads them.

The thing to check is therefore the body. For compaction on demand, a beta that summarizes a conversation, it should hold this field:

```json
"anthropic_beta": ["compact-2026-09-04"]
```

Copying the name into a header would not turn the beta on at this endpoint.